A Claude Team owner who wants members to stop choosing between chat and Cowork before each task can merge the two on web, desktop, and mobile. Members then open an ordinary chat, and if the request calls for running code or handling files, Claude continues in a cloud environment that Anthropic manages (a Cowork cloud session) without asking anyone to switch modes, then hands back the result to review. This is the unified Claude experience. Signed in as Owner or Primary Owner, go to Organization settings > Capabilities and switch on Chat and Cowork unified; some users may have to refresh the app first.